A paraplanner needs figures for a family trust, and a lookup by the trust's bare name returns no match. The file `ask-caisey.md` in Anthropic's Claude for Financial Advisors plugin describes this failure and has a rule for it. When asking CAISey, CAIS's assistant, about an account, Claude is told to put the word "account" after the account's name. The file's example is "the Vasquez Family Revocable Trust account". The reason it gives is that without that word CAISey searches its households for the name and finds none. A question sent through the `ask_caisey` tool about the paraplanner's trust therefore carries the trust's name as it was handed over, followed directly by "account".